**Our Git server lives on an internal network with a private IP. I added it to the allowed hosts on self-hosted Claude Managed Agents. Is that enough?**

One more step is needed. Add the hostname to `git.private_hostnames`, which identifies the hosts from `git.allowed_hostnames` that resolve to a private address. For any hostname not on that second list, the server connects only to public addresses.

Write these entries without a port. If `git.allowed_hostnames` contains `git.example.com:8443`, the matching `git.private_hostnames` entry is `git.example.com`. Keep the host in both lists, since the private list draws from the allowed one. `git.private_hostnames` is file-only, so it goes in the server's YAML settings file and has no environment variable.